**What decides who can do what in Security Center?**

*New admin here. Two colleagues open the claude.ai Security posture page, and only one of them is able to attest. What controls that?*

Their roles do. On the Security posture page (headed **Security Center**), a member's role settles four things: whether the member can see the page, attest on it, clear an attestation, and turn the page off and on. A colleague who can see the page but cannot attest fits **Can view**, a setting that a custom role can have in its **Security posture** row.

One condition sits above every role: Security posture has to be available to your organization. Where it isn't available, no role gives access to the page, and that includes **Owner**.